# Troubleshooting: "Close your personal account" is missing from Claude's settings

**Symptom:** You belong to a Claude Team or Enterprise organization and want to move your personal account into it, but Settings > Account doesn't show Close your personal account, the place where a move normally starts.

**Wrong account.** The option is in the organization account. Click your initials or name in the lower left corner and switch.

**No seat.** Ask your admin whether you have a seat in the organization. Owners need one as well.

**Two email addresses.** Both accounts must share an address. Claude stores chats and projects under the email you log in with, migration can't carry chats from one address to another, and an account's address can't be changed. Since creating a Team plan requires a work email, earlier chats and any subscription under an address such as Gmail remain untouched in the personal account. Click "Log out" and log in with the earlier address to reach them.

**Apple App Store subscription.** Pro, Max, or Ultra subscribers through Apple look for "Move to [your organization]" under Settings > Account, on the web or in Claude Desktop. Those invited to a Team can choose "Bring my work to [your organization]" on joining. "Start fresh," which closes the account without moving anything, isn't offered until the App Store plan has ended.

**A banner.** If the top of Claude says "Choose what happens to your personal data," use that banner instead.

**Organization settings.** When none of these checks explains it, ask your admin. In an organization with HIPAA readiness or customer-managed encryption keys (CMEK) turned on, the option and the migration choices are hidden, and your personal account is left as it is.